**We're an AWS shop. Can we get Claude Opus 5.5 there, and what is it meant for?**

Yes, and by two routes: when Claude Opus 5.5 (`claude-opus-5-5`) was released on September 22, 2026, it was offered on both Claude in Amazon Bedrock and Claude Platform on AWS. The other launch platforms were the Claude API, Claude Models on Google Cloud (Google managed) and Claude in Microsoft Foundry.

Anthropic released the model for long-running agentic coding and knowledge work. It launched with a context window of 1M tokens and a maximum of 128k output tokens. Adaptive thinking is always on for Claude Opus 5.5, which means it can't be disabled.